# Design note: keeping customers apart under Enterprise Managed Auth

Enterprise Managed Auth (EMA) on Claude Team and Enterprise plans lets Claude obtain a connector access token by presenting a signed identity assertion. A workspace is one customer's tenant in the connector's product, and it trusts particular assertion issuers.

**Threat.** An issuer URL is not a secret, and anyone operating an identity provider chooses what goes into `email`. An attacker who controls a workspace can register another customer's issuer URL there, or an identity provider of their own.

**Control 1: scoped lookup.** The authorization server searches only the membership of the workspace the assertion resolved to and issues a token for that workspace only. It picks the lookup from `iss`, and recognizes a Claude issuer by the exact host `identity.anthropic.com`.

**Control 2: verified email.** Claude-issued assertions are matched on `email`, since their `sub` is opaque. Such a sign-in proceeds only if the service has verified the user's address or the workspace has verified its domain.

**Control 3: a restricted scope.** In express admin setup, Claude registers the issuer using `ema_issuer:manage`. That scope goes only to the client registered for Claude or to `https://claude.ai/oauth/mcp-oauth-client-metadata`, plus its `/confidential_client` form when the server lists `private_key_jwt`. Client ID and redirect URI must match in full, and the scope is never granted unrequested.

**Control 4: setup endpoint checks.** Each call must pass four tests: the token has the scope, the approver administers the workspace, the issuer isn't registered by another customer's workspace, and the issuer satisfies the admin settings checks. Two kinds of issuer are acceptable. One is a Claude issuer URL: `https`, exact host `identity.anthropic.com`, path `/issuers/<issuer-id>`. The other, where the workspace has single sign-on, is the issuer URL of the identity provider account it signs in through. Administrator approval doesn't make any other issuer acceptable.